Two administrators at different companies might compare screens in Claude and find that one has a section called Plugins while the other has Libraries or Library. All three labels refer to the same fifth section of the new Organization settings menu on Team and Enterprise plans. The remaining four groups of pages are called Organization, Spend, People, and Products.